Two gateways sit in front of a news fact-checking tool, and they attach different HTTP headers to otherwise identical requests. The team needs to know whether a conversation bouncing between gateways can lose Claude's prior reasoning, and which header differences deserve attention.

Most deserve none. Preserved thinking on the Claude API reuses replayed `thinking` blocks once a prefix check confirms that the conversation before them is unchanged, and request headers are not part of that compared prefix. One category is an exception: a beta that makes the API inject a tool server-side, namely code execution or the web-search fallback. Such a beta changes the tool set even though the request body is byte-for-byte the same. So compare the two gateways' beta headers specifically, and make sure a tool-injecting beta is applied consistently across all requests of a conversation.